**Q: I've done dark mode plenty of times, so I was about to duplicate all my MCP App's color rules under `[data-theme="dark"]` for Claude. That's required, I assume?**

Not for colors that come from Claude's variables. The token values Claude gives an MCP App are written with the CSS `light-dark()` function, which picks between a light and a dark value according to `color-scheme`. After `applyDocumentTheme` from `@modelcontextprotocol/ext-apps` has set the root `color-scheme`, each `--color-*` variable yields the correct variant with no `[data-theme]` selectors from you.

```ts
if (ctx.theme) applyDocumentTheme(ctx.theme);
if (ctx.styles?.variables) applyHostStyleVariables(ctx.styles.variables);
```

Here `ctx` is the host context. Run these lines after `connect()` and again on the `hostcontextchanged` event, so a user toggling dark mode is picked up. A single rule such as `color: var(--color-text-primary)` then serves both modes.